**Q: How do I kick off a dynamic workflow from the Agent SDK, and what keeps the parallel agents' verdicts honest?**

Recipe 08 of the Claude Agent SDK cookbook in anthropics/claude-cookbooks (`08_Dynamic_workflows.ipynb`) covers both. A dynamic workflow is a JavaScript orchestration script, written by Claude, that a runtime executes across parallel subagents. For triggering, the recipe covers the `Workflow` tool, `allowed_tools` and streaming run progress. It also teaches you to read the generated scripts, which use `agent()`, `parallel()`, `pipeline()`, phases and structured output schemas. For verdicts, it demonstrates fan-out with adversarial verification: one verifier runs per claim in parallel, and a skeptic agent challenges each verifier before its verdict counts.